A session that sits idle with a `requires_action` stop reason does not use up the wait of an `ant` CLI worker in self-hosted Claude Managed Agents (beta). Other idle time does count, and at the limit `ant beta:worker poll` proceeds to the next work item while `ant beta:worker run` exits. The limit is `60s` unless you change it, and `0` disables it. The flag is `--max-idle`, which belongs on the `run` command whenever `poll` uses an `--on-work` script, because `poll` then ignores it.